# Choosing between a fixed proxy and a PAC file in Claude Desktop on 3P

Administrators of Claude Desktop on 3P have two managed-configuration keys for routing traffic through a proxy. Both are strings, and both have existed since version 1.44121.1.

**Pick `egressProxyUrl` (Proxy server URL) when one proxy should carry the traffic.** The app's traffic and the agent's traffic go through the HTTP proxy you name, in place of the operating system's proxy settings. The value has two restrictions: a SOCKS proxy is rejected, and so is a URL with embedded credentials in the `user:pass@` form.

**Pick `egressProxyPacUrl` (Proxy auto-config (PAC) URL) when the route depends on the request.** The value is the URL of a PAC file, which decides the proxy for each request.

**If both keys are set,** the PAC URL wins.

Failure behavior is often the deciding factor, because the two keys fail in opposite directions:

| What fails | Result |
| - | - |
| The `egressProxyUrl` proxy is unreachable | Requests fail; they do not connect directly |
| The app can't fetch the PAC file | The app goes direct |
| Claude's VM on macOS or Windows does not get its copy of the PAC file at start | The VM goes direct until its next start |

An organization that cannot accept the direct fallback of a PAC setup should block direct connections. The stricter failure mode of `egressProxyUrl` does not make that key a security boundary: it sets a route and is not a network access control.